The ToolUniverse integration for Claude lists these genomic and health data sources: GTEx for tissue-specific gene expression, GWAS Catalog for genome-wide association studies, ClinVar for genetic variation and disease relationships, OMIM (Online Mendelian Inheritance in Man), and TCGA for cancer genomics data. It runs as a desktop extension in the Claude Desktop App. ToolUniverse accepts no responsibility for the accuracy, completeness, or continued availability of these third-party sources.